The session history is where you verify that an agent completed a scheduled job on self-hosted Claude Managed Agents. A run's success status can't settle the question, because the server marks a scheduled run successful the moment its session starts. If a model call fails after that point, the run still counts as a success. Read the history of the session that the scheduled deployment started to see whether the work was finished.